**Q: I'd be the one adding people and handling the invoices. Did the Claude Team plan include anything for that job?**

It did. The Claude Team plan, which Anthropic announced on May 1, 2024, introduced administrative tools for controlling user management and billing management. Anthropic listed this feature as "Admin tools and billing management" and said the tools allow easier onboarding and less overhead. Those two benefits are Anthropic's claims from the announcement. The tools belong to the workspace that a team creates under the plan, alongside the increased usage that the plan gives to members.